`ErrorDetails` in the Claude API reference holds the full list of error codes. An error code is a value that some errors carry at `error.details.error_code`. It matters because a single error `type` can stand for several causes, and the code picks out one of them. The list is not fixed, since more codes can be added. When an error arrives with no code, or with one that the application does not recognize, the handler should rely on the error's `type` or its HTTP status.